A command denied in Claude Code's auto mode gained two retry routes on April 1, 2026, in version 2.1.89. For the user, the denial raises a notification and the command is listed in the Recent tab of `/permissions`, with `r` as the retry key. For automation, a hook that runs after auto mode classifier denials can return `{retry: true}` so the model knows it can try again. That hook is `PermissionDenied`.